**Adding subagent previews to an app that already previews the session**

If preview rendering already works against the session-level stream of Claude Managed Agents (beta), extending it to subagents requires no new reconciliation logic. Gathering deltas and then swapping in the buffered `agent.message` works the same way on a session thread stream. The part to duplicate is the state. An app holding the session stream plus three thread streams has four connections, so it runs four accumulator instances, one dedicated to each.